Get Connector Usage (`GET /v1/organizations/analytics/connectors`) in the Claude API typically makes its data available with a 1-day lag, though the lag varies by query. Figures may be revised by a few percent over the days that follow. When a requested date is too recent, the error names the latest available day. The endpoint is for organizations on a Claude Enterprise plan and requires the `read:analytics` scope on the API key.